**Our monitoring flags every Claude response where the `thinking` string is blank. Should that alert stay?**

Remove it, since a blank string there is expected. The Messages API hides the text of Claude's reasoning by default. A request to `claude-opus-5-6` with `thinking={"type": "adaptive"}` can return content like this:

```json
{
  "content": [
    {"type": "thinking", "thinking": "", "signature": "EosnCkYICxIMMb3LzNrMu..."},
    {"type": "text", "text": "**Apply the 25% discount first, then the $15 coupon.** You'll pay **$81.00**. ..."}
  ]
}
```

The first block is a thinking block with no readable text and a `signature`, which is an encrypted copy of the full thinking. The block after it, of type `text`, carries the answer. Nothing in this response failed or went missing.